**My understanding was that every organization moved off live artifacts in Claude Cowork on August 19, 2026. Is that right?**

Not every organization did. In general, artifacts made in Claude Cowork on or after August 19, 2026 behave like any other Claude artifact, and the term "live artifact" covers the ones made in Cowork before that date. Three kinds of organization keep using live artifacts, though:

- those that use customer-managed encryption keys (CMEK)
- those that use zero data retention (ZDR)
- those that use a HIPAA-ready configuration

Any one of these is enough. If your organization has one of them in place, expect to continue working with live artifacts in Cowork.